**How Tabnine moved from an in-house LLM to Claude**

Tabnine, an AI coding assistant, prioritizes privacy, security and personalization. At first it ran on a proprietary large language model (LLM) developed in-house, but Anthropic's case study of the company describes that arrangement as a temporary measure. Tabnine then went looking for a more sophisticated LLM in order to improve the developer experience, and the search led it to Claude.